**Test cases for a Python function that parses Claude API responses**

This helper takes a decoded Claude API response and returns the answer plus the assistant turn to send back later.

```python
def parse(response):
    answer = "".join(
        b["text"] for b in response["content"] if b["type"] == "text"
    )
    turn = response["content"]  # every block, unfiltered
    return answer, turn
```

Four fixtures cover the shapes that thinking produces.

**Fixture A: thinking first.** Whenever a response includes thinking, a `thinking` block occupies position zero. An implementation that reads `response["content"][0]["text"]` fails here, since that block has no `text` field. The helper passes because it filters on `type`.

**Fixture B: a signed block with no text.** The expected result is that `turn` still contains the block. A signature is what makes an empty thinking block valid, and it is returned to the API the same way as a block full of text. A "cleanup" step that discards blank blocks should fail this test.

**Fixture C: blank despite `"summarized"`.** The request set `display` to `"summarized"` on Claude Opus 5.6 or Claude Sonnet 5.6, and the block still has no text. The parser must not raise an error, because these two models can do this even when the response ends normally. The caller should read the stop reason to learn whether the output limit or a refusal cut the reasoning short.

**Fixture D: no thinking block.** The request set `tool_choice` to `any` or named a tool, so the response begins with the tool call. The parser must accept that too. If the application wants Claude able to think first, the remedy lies in the request: set `tool_choice` to `auto` and state in the prompt when to call the tool.